In a chemistry teaching lab, students ask an assistant for the next step, run a six-minute spin in the centrifuge, and come back. The API bill is many times what the developer saw while testing with rapid-fire questions.

The likely cause is the prompt cache duration. A 5-minute cache expires during a 6-minute gap, so the stored prefix has to be written again. Anthropic measured a 20-issue triage session with a 6-minute pause on every turn:

| Setting | Claude Fable 5.1 | Claude Fable 5.2 |
| --- | --- | --- |
| 5-minute cache | $22.89 USD | $20.36 USD |
| 1-hour cache | $3.01 USD | $2.61 USD |
| Keep-alive | $2.62 USD | $2.50 USD |

Keep-alive means the 5-minute cache plus a `max_tokens: 0` request on the unchanged prefix every 4 minutes. On either model, moving the lab assistant to the 1-hour cache or to keep-alive requests avoids the most expensive setting.